**Q: I load the Zoom Video SDK from the CDN and my code sits in `<script type="module">`. How do I avoid running before the SDK is ready?**

That combination has a race condition: the SDK may not be loaded when your module runs. The video-sdk/web skill of the Zoom plugin, in Anthropic's knowledge-work-plugins repository, uses a `waitForSDK` helper. It checks every 100 ms for `WebVideoSDK`, the name the CDN build exports, and rejects with 'SDK failed to load' once the timeout (default 10000 ms) passes. After it resolves, `ZoomVideo` is taken from `WebVideoSDK.default`.

```javascript
function waitForSDK(timeout = 10000) {
  return new Promise((resolve, reject) => {
    if (typeof WebVideoSDK !== 'undefined') {
      resolve();
      return;
    }
    const start = Date.now();
    const check = setInterval(() => {
      if (typeof WebVideoSDK !== 'undefined') {
        clearInterval(check);
        resolve();
      } else if (Date.now() - start > timeout) {
        clearInterval(check);
        reject(new Error('SDK failed to load'));
      }
    }, 100);
  });
}

await waitForSDK();
const ZoomVideo = WebVideoSDK.default;
```